The Update External Key endpoint of the Claude API (beta, `POST /v1/organizations/external_keys/{external_key_id}`) treats its three body fields differently. `display_name` is always editable. `geo` and `provider_config` cannot be changed once any workspace references the external key config, which is the organization's CMEK configuration. A Google Cloud key has a stricter rule, because its provider and `key_name` cannot be changed at all.